A team wiki or a browser bookmark that pointed to `console.anthropic.com` did not break when Anthropic relocated the site on January 12, 2026. An automatic redirect carried visitors from the old address to the new one. The relocation was one step in consolidating the Claude brand, and it placed the Claude Console at `platform.claude.com`.